Keep a list of every cloud account and project as you link them in Anthropic's Verification Portal, because someone at Anthropic may need it. In one case, the work after linking consists of telling your Anthropic account team exactly which accounts or projects are now linked. That case is linking in order to send user profile IDs, which you do from the organization that creates your user profiles.